`marketplace_entitlement:read` and `marketplace_entitlement:read:admin` both carry the description "View entitlements" in Zoom's list of classic OAuth scopes. The Zoom plugin's reference in anthropics/knowledge-work-plugins shows the same two APIs under each of them: Get app user entitlements and Get a user's entitlements. Both scopes sit in the Marketplace category.